**Multi-group spend limit setting (Claude Enterprise)**

The Multi-group spend limit setting controls which limit applies when a member of a Claude Enterprise organization belongs to more than one group with a spend limit. To set it, find "Member limit from groups" in the Spending defaults section and select "Higher group limit" or "Lower group limit" from the dropdown. The setting matters only for members who have no individual spend limit, because an individual limit applies regardless of group membership.